In a game studio's build assistant, a finished asset bake occasionally vanishes from the conversation. Each case follows an API error: the code caught the exception, moved on to the designer's next message, and assumed the bake result was queued for later delivery.

The assistant uses the SDK's thread helper for message threads, the Messages API beta (header `message-threads-2026-08-12`) that keeps a conversation on the server for a short time. A call to the helper can fail before a response starts, and an API error counts as such a failure. The helper then drops the messages given to that call.

Send those messages again. Hold on to everything you pass to the helper until the call succeeds, including any late result, the outcome of an async tool call delivered on a later request. For this studio, the retry must contain the bake result once more.